`REVIEW.md` in anthropics/anthropic-sdk-go (the Anthropic SDK for Go) flags as Important a new runtime check of an API response, including a model's tool input, or a new runtime type check of input the caller's types cover, where the code could go on without it. A clearer error for a value that would fail anyway is no justification, nor is being more idiomatic or more robust. The rule excludes null checks on optional values, values deciding a security or permission question, a tool runner parsing tool input into the tool's declared type, and reading into an error body that may not be an object where the read would otherwise throw (its fields still pass through as-is).